An inline event loop in a Rust client for Claude Managed Agents (beta, under `client.beta()`) runs each tool and approval directly inside the loop that reads a session's event stream. Such a loop answers one tool call at a time. While a tool is running or an approval is pending, the code does not return to `stream.try_next()`, so the next event waits unread.

```rust
let mut stream = events.stream(&session.id).await?;
while let Some(event) = stream.try_next().await? {
    // a tool or approval handled here holds up the next read
}
```

Here `events` is `client.beta().sessions().events()`.